**Beta and non-beta block methods share names in the Claude API Java SDK v3**

Java SDK v2 used different method names for block lists in beta and non-beta code. Version 3 (API version `2026-10-21`) has one name per role on the builders of `MessageCreateParams`, `StructuredMessageCreateParams`, `MessageCountTokensParams`, and `BatchCreateParams.Request.Params`:

| v2 | v2 beta | v3 |
| --- | --- | --- |
| `addUserMessageOfBlockParams` | `addUserMessageOfBetaContentBlockParams` | `addUserMessageOfContentBlockParams` |
| `addAssistantMessageOfBlockParams` | `addAssistantMessageOfBetaContentBlockParams` | `addAssistantMessageOfContentBlockParams` |
| `addSystemMessageOfBlockParams` | `addSystemMessageOfBetaContentBlockParams` | `addSystemMessageOfBlocks` |

The content class's `ofBlockParams`, `blockParams()`, `isBlockParams()`, `asBlockParams()`, and the visitor method `visitBlockParams` converge too. Whether v2 spelled the fragment `BlockParams` or, in beta, `BetaContentBlockParams`, v3 spells it `ContentBlockParams`.